Annika's company runs its monitoring on Datadog's EU site. While setting up Claude Tag, she picked the entry simply labeled **Datadog**, pasted in freshly created keys, and found that they didn't work. She checked them for typos twice.

The mismatch is the site. Datadog has a separate API host per site, and a key only works against its own. The plain **Datadog** entry in Claude Tag is for US1 at `api.datadoghq.com`, so a key from an EU account fails there.

Annika goes to **Organization settings > Claude Tag > Claude's connectors**, clicks **Add**, and selects **Datadog (EU)**, whose host is `api.datadoghq.eu`. The same rule holds for the US3, US5, AP1, AP2, and US1-FED entries: the entry chosen has to match the site of the Datadog account that issued the keys.